**Keeping users on the Claude Code build you distribute**

A team that ships Claude Code to its users through its own distribution channels needs them to stay on the provided version. Switching off background updates with `DISABLE_AUTOUPDATER` leaves two manual routes open, `claude update` and `claude install`. To close those as well, use the `DISABLE_UPDATES` variable instead, which blocks both commands along with automatic updating.